The content-strategy skill in Anthropic's Small Business plugin has a rule for direct invocation, the case where the business owner asks for a sales brief outright. Claude is told to run the skill and return the brief. The instruction in the skill's "More sources" reference file reads: "If the owner asks for a sales brief, run this and return the brief. Don't route them anywhere else."